**The `{"type": "organization"}` scope on Claude API keys**

`{"type": "organization"}` is the value of `scope` that the Claude Admin API returns, in API version `2026-10-21`, for an API key scoped to the entire organization:

```json
"scope": {"type": "organization"}
```

That object contains no `workspace_id`. Every other key, meaning one scoped to a workspace, has `scope.workspace_id` set to the real ID of its workspace. Keys in the default workspace follow the same rule and report an actual ID.